**Sent `user.interrupt` to a Claude Managed Agents session paused at its budget. No error, but no trace of it in the event list. Did it get dropped?**

It was accepted and then ignored, which is the defined behavior. `user.interrupt` is among the events that a session still accepts at its spend cap, so the request doesn't fail. When the session is paused at its budget, meaning all of its threads are paused at the cap, the interrupt changes nothing and is left out of the event list. It won't unblock the session either. To get the work moving again, raise the budget or remove it.